**An unknown-operation error before the Claude API is ever reached**

Sometimes federation on AWS stops at the first step: the workload's STS client claims that the operation it was asked to run does not exist. One thing to verify is the AWS SDK version, which must include the API. The other is the endpoint, since the API is unavailable outside regional STS endpoints, and the client should be fixed to a region like `us-east-1`. Both checks concern `GetWebIdentityToken`, the call that issues the identity token for Claude API Workload Identity Federation.